**Redoing only one side's contract playbook**

A contracts team may need to answer playbook questions for just its selling side or just its buying side, without repeating questions whose answers don't depend on side: practice setting, role and integrations (Part 0), team, volume and mix (Part 1), and the escalation matrix (Part 3). In Anthropic's claude-for-legal repository, the commercial-legal plugin handles this by re-running Part 2 alone and recording the results under `### Sales-side playbook` or `### Purchasing-side playbook`. The option is the cold-start-interview skill's `--side` flag:

```
/commercial-legal:cold-start-interview --side purchasing
```